**Aren't beta headers just for trying new model abilities?**

*That's what I always assumed, so I was surprised that defining an agent, which is basically saved configuration, asks for one.*

That's half of their purpose. On Claude Platform, a beta header gives you access to two kinds of things before they become part of the standard API: new model capabilities and experimental features. Claude Managed Agents agent configurations are a beta feature of this sort. An agent configuration is a reusable, versioned bundle of the model, system prompt, tools, MCP servers and skills that shape how Claude behaves in a session. The header that the feature requires is `managed-agents-2026-04-01`, and the beta status holds on every model.